**Main session timeout during Zoom breakout rooms**

The main session is the part of a Zoom meeting that participants leave when they are split into smaller breakout rooms. The breakout-rooms reference in the Zoom plugin's meeting-sdk skill, kept in the GitHub repository anthropics/knowledge-work-plugins, lists a session timeout among its limitations. If no participant remains in the main session while breakout rooms are running, the main session may close after a timeout. The reference therefore advises making sure that at least one participant stays in the main session, and that participant can be the host or a bot.